`Streaming()` on a C# tool runner returns a nested async sequence with one inner stream for each API call to Claude, read with two `await foreach` loops. The runner (beta) comes from `client.Beta.Messages.ToolRunner`, which takes a `MessageCreateParams` first and the tools second. `calculateSumTool` is a tool defined earlier.

```csharp
var runner = client.Beta.Messages.ToolRunner(
    new MessageCreateParams
    {
        Model = Model.ClaudeOpus5_6,
        MaxTokens = 1024,
        Messages = [new BetaUserMessageParam { Content = "What is 15 + 27?" }],
    },
    [calculateSumTool]
);

await foreach (var stream in runner.Streaming())
{
    await foreach (var streamEvent in stream)
    {
        // handle streamEvent
    }
}
```